**Which module of "Claude with Amazon Bedrock" matches your need?**

The Claude Academy course "Claude with Amazon Bedrock" is organized by topic, so a learner with a specific problem can find the matching lessons by module.

*You want Claude to work with functions that you write.* Go to Tool use. Its lessons cover tool functions, JSON Schema for tools, handling tool use responses, running tool functions and sending tool results. Later lessons take up multi-turn conversations with tools, adding multiple tools, batch tool use, structured data with tools, flexible tool extraction and the text editor tool.

*You are building search over your own text.* Choose Retrieval Augmented Generation (RAG). It teaches text chunking strategies, text embeddings, the full RAG flow and how to implement it, BM25 lexical search, a multi-search RAG pipeline, reranking results and contextual retrieval.

*Your inputs are images or PDFs, or you want to learn about citations.* Features of Claude is the module. Besides image support, PDF support and citations, it covers extended thinking, prompt caching and the rules of prompt caching. It closes with quiz 6 of 8, listed at 3 minutes.

*You need to build on the Model Context Protocol (MCP).* The module of that name covers MCP clients, project setup, defining tools with MCP, the server inspector, implementing a client, defining resources, accessing resources, defining prompts and using prompts in the client.